**Reusing Cowork group targeting in chat**

An Enterprise organization that has already targeted groups for Claude Cowork does not need to repeat that setup for chat, because the targeting carries over. Group members get the same skills in web chat, in Claude Desktop's "Chat" tab, in Cowork, and, when signed in with a Claude account, in Claude Code in the terminal. The mechanism is provisioning skills through a plugin assigned to a group.